**A pairing session: adding a feature without adding a client (Anthropic Java SDK)**

Two developers were extending a Java application that already called the Claude API through one synchronous `AnthropicClient`.

**Priya:** The new preview feature shouldn't block, and it has to reach a different URL. I'll build a second client for it.

**Tomás:** Keep it to one per application. Each client carries a connection pool and thread pools, and those are more efficient when requests share them.

**Priya:** Then how do I change the URL? Ours goes to the default, `"https://api.anthropic.com"`. If I set `ANTHROPIC_BASE_URL`, or the `anthropic.baseUrl` property that overrides it, the `fromEnv()` client moves too.

**Tomás:** For a temporary change, call `withOptions()`. Any client or service has it. You get modified settings on the same pools, and the original isn't affected.

**Priya:** And the non-blocking part? Don't I need `AnthropicOkHttpClientAsync.fromEnv()`?

**Tomás:** That's one route, and it gives you an `AnthropicClientAsync` from the start. The other is to call `async()` on the synchronous client you already have. Both make `messages().create(params)` return a `CompletableFuture<Message>`.

```java
AnthropicClient previewClient = client.withOptions(optionsBuilder -> {
    optionsBuilder.baseUrl("https://example.com");
});

MessageCreateParams params = MessageCreateParams.builder()
    .maxTokens(1024L)
    .addUserMessage("Hello, Claude")
    .model(Model.CLAUDE_OPUS_5_6)
    .build();

CompletableFuture<Message> preview = previewClient.async().messages().create(params);
```

**Priya:** Users often close the preview early. Can I drop the request?

**Tomás:** Cancel that future. On Java 9 or later, the SDK then aborts the HTTP request and makes no further retries. Check the runtime first, because that behavior isn't promised for Java 8.